A slow pull from several platforms can look like a silent hang, and an unavailable platform should not damage unrelated parts of a report. Anthropic's Claude for Financial Advisors plugin addresses both in its alts-brief skill. Claude is instructed to say in advance what it is collecting and for what reason. It then runs Step 1 (the alts book) and Step 2 (the liquid and IPS picture) at the same time, which works because they touch different systems with no shared state and a gap in one never degrades the other.